**Q: I have meeting notes, specs, and customer interviews for one product launch. Should I feed them to Claude a few at a time, or split them across several projects to keep each one small?**

Put them together, and do it at the start. For Claude projects that use retrieval augmented generation (RAG), the recommended practice is to add all relevant documents and files upfront, because the more context Claude has access to, the better it can assist you. Grouping related documents in the same project also lets Claude draw connections between sources, such as an interview and a spec.

RAG gives you room for this. On paid plans (Pro, Max, Ultra, Team, and Enterprise), it activates automatically near the context window limit and expands capacity by up to 10x.